The `helm install mcp-tunnel` command below puts Anthropic's MCP tunnel stack (research preview on Claude Platform) into the `mcp-tunnel` namespace of a Kubernetes cluster, using chart version 2.1.0 and the settings in `values.yaml`. With programmatic access, the setup component that provisions credentials runs as a pre-install hook Job, and the command does not return until that Job completes. A Job that succeeds is deleted by Helm automatically.

```bash
helm install mcp-tunnel \
  oci://us-docker.pkg.dev/anthropic-public-registry/charts/mcp-tunnel \
  --version 2.1.0 \
  --namespace mcp-tunnel --create-namespace \
  -f values.yaml
```